Prompt caching bills reads as a percentage of base input price, and that percentage belongs to the model. Claude Fable 5.2, Claude Mythos 5.2, Claude Fable 5.1 and Claude Mythos 5.1 charge 2.5%. Claude Opus 5.6, Claude Opus 5.5, Claude Sonnet 5.6 and Claude Sonnet 5.5 charge 5%. Models outside those two groups, Claude Sonnet 4.6 among them, charge 10%, which on Sonnet 4.6's $3 base works out to $0.30 per million tokens.